**"Your own CA" for an MCP tunnel: creating the CA**

"Your own CA" is a certificate option for Claude Enterprise MCP tunnels in which you create a certificate authority for one tunnel only. It lasts 5 years, and you replace it more than 90 days before expiry. Run this in a new, empty directory:

```bash
(umask 077; openssl req -x509 -newkey ec -pkeyopt ec_paramgen_curve:secp384r1 \
  -pkeyopt ec_param_enc:named_curve -nodes -sha384 -days 1825 -keyout ca.key -out ca.crt \
  -config <(printf '%s\n' '[req]' prompt=no distinguished_name=dn x509_extensions=ca \
    '[dn]' 'CN=MCP Tunnel CA' '[ca]' basicConstraints=critical,CA:TRUE,pathlen:0 \
    keyUsage=critical,keyCertSign,cRLSign subjectKeyIdentifier=hash))
```

Don't deploy your company CA. The key is readable by anyone who can read `data/` (Docker Compose) or the namespace's Secrets (Kubernetes).